Halfway through a refactor, a freelance developer wonders which command will tidy her code and which will only tell her that it is untidy. She also wants to catch type mistakes and broken behaviour before anyone reviews her work.

Claude Code Base Action, the GitHub Action for running Claude Code in workflows, provides four development scripts that cover this, all run through the Bun runtime:

| Command | What it does |
|---|---|
| `bun test` | Runs all tests |
| `bun run typecheck` | Type checks the code |
| `bun run format` | Formats code with Prettier |
| `bun run format:check` | Checks code formatting |

To have the code formatted, she runs `bun run format`, which uses Prettier, the project's code formatter. To see whether the formatting passes, she runs `bun run format:check`. The other two scripts answer her questions about types and tests.